Searching transcripts across several meetings, pulling up any meeting's summary and outline, identifying action items and their owners, and retrieving memos captured on the go are all things a user can do from within Claude with a single plugin. These abilities come from the Vibe AI plugin in the Claude marketplace, which works on meetings recorded with Vibe Bot, Vibe Dot or the Vibe AI app.